**A 404 doesn't always mean the group is missing**

*I keep getting 404 when I fetch a group's Claude Code managed settings, and I'm sure the group exists. I assumed 404 meant I had the ID wrong. What else could it be?*

Check your headers first. Every request to the Claude API's Get RBAC Group Claude Code Managed Settings endpoint (`GET /v1/organizations/claude_code/managed_settings/rbac_groups/{rbac_group_id}`) must include this beta header:

```
anthropic-beta: ce-claude-code-managed-settings-2026-10-06
```

Leave it out and the endpoint answers `404`. The same `404` comes back when your organization has not been enabled for this beta. The Claude Code Managed Settings API is in beta and limited to Claude Enterprise organizations, so confirm both the header and your organization's access before suspecting the ID.